`ToolUseBlockParam` and `ToolResultBlockParam` are the block types for non-beta tool use in the Claude API Java SDK. They come from `com.anthropic.models.messages`, as do the `Tool*` classes, for example `ToolTextEditor20250728` and `ToolBash20250124`. The beta endpoint has its own tool classes, which follow the pattern `BetaTool*` and are imported from `com.anthropic.models.beta.messages` instead.

```java
import com.anthropic.models.messages.ToolUseBlockParam;
import com.anthropic.models.messages.ToolResultBlockParam;
import com.anthropic.models.messages.ToolTextEditor20250728;
import com.anthropic.models.messages.ToolBash20250124;
```